**We've shipped plenty of web apps, but this is our first Zoom App. What security boxes need ticking before we publish?**

The App Publishing Checklist in the Zoom plugin's in-meeting apps guide (anthropics/knowledge-work-plugins) has four items that concern security. All responses should carry OWASP security headers. HTTPS should be enforced, with a valid SSL certificate. OAuth should be implemented with PKCE, which the checklist words as "PKCE OAuth implemented". The domain allowlist should also be configured. The headers item says "on all responses", so it applies to every response that the app sends. The remaining checklist entries deal with error handling, a fallback interface, screen-size testing and Marketplace submission.